The `proxy` argument of `DefaultHttpxClient` routes the Anthropic Python SDK's Claude API requests through a proxy server. The class is imported from `anthropic`, constructed with the proxy URL, and passed to `Anthropic(...)` as `http_client`. A raw `httpx2.Client` should not take its place, because `DefaultHttpxClient` keeps the SDK's default timeouts and connection limits, and a client from the `httpx` package must never be used.

```python
from anthropic import Anthropic, DefaultHttpxClient

client = Anthropic(
    http_client=DefaultHttpxClient(proxy="http://my.test.proxy.example.com"),
)
```